Allowing a host so that an agent can read from it also lets the sandbox send data there. Package publishing and `git push` are uploads that a Claude Managed Agents (beta) sandbox can direct at any allowed host, and a credential planted in text the agent reads can be used if a command supplies it. Every reachable host is thus a route that a prompt injection could use to move files out. The cause is that the environment's network access, including `allowed_hosts` under `limited` networking, is granted per host and not per operation.